Can a model call be linked to the session it came from? When a self-hosted Claude Managed Agents server uses the Claude API as its inference provider, which is the default, the call itself carries that information. Alongside the conversation so far, tool inputs and tool results included, the server sends identifiers for the session and for the agent and environment that the session uses. These are the session ID, the agent ID, and the environment ID.